**The `"tool_use"` → `"end_turn"` sequence in the Claude Messages API**

`"tool_use"` and `"end_turn"` are the two `stop_reason` values that appear, in that order, when a Claude API exchange involves one tool call. In Anthropic's calendar example with `claude-opus-5-6`, the first response stops with `"tool_use"` because Claude is waiting for the tool's output. The application runs the tool and sends the result back, and the second response stops with `"end_turn"` and holds natural language for the user.

```python
# Python SDK
print(f"stop_reason: {response.stop_reason}")  # tool_use
print(f"stop_reason: {followup.stop_reason}")  # end_turn
```

Here `response` is the first API reply and `followup` is the reply to the request carrying the result.